**Q: What does a policy proposal for NVIDIA OpenShell actually look like? I'm reading through the self-hosted sandboxes example in anthropics/claude-quickstarts.**

That example includes `policy_advisor.md`, an unmodified copy of NVIDIA OpenShell's policy advisor guide from OpenShell v0.1.2. The guide shows a proposal, meaning a request to allow a blocked network action, as JSON with two top-level fields: an `intent_summary` string and an `operations` array of `addRule` entries. Every `addRule` has a `ruleName` and a `rule`. The `rule` contains `name`, `endpoints` and `binaries`, and each binary is identified by its `path`. This is the guide's example:

```json
{
  "intent_summary": "Allow gh to update repository contents in NVIDIA/OpenShell only.",
  "operations": [
    {
      "addRule": {
        "ruleName": "github_api_repo_contents_write",
        "rule": {
          "name": "github_api_repo_contents_write",
          "endpoints": [
            {
              "host": "api.github.com",
              "port": 443,
              "protocol": "rest",
              "enforcement": "enforce",
              "rules": [
                {
                  "allow": {
                    "method": "PUT",
                    "path": "/repos/NVIDIA/OpenShell/contents/**"
                  }
                }
              ]
            }
          ],
          "binaries": [
            {
              "path": "/usr/bin/gh"
            }
          ]
        }
      }
    }
  ]
}
```